A high school department head reviews lesson plans during short breaks and wants documents he can skim. He asks what limits apply to plans made with the `k12-lesson-plan-creation` skill in Claude for Teachers.

The skill's output contract treats brevity as a hard requirement for every document. A paragraph is at most 3 sentences, and anything longer is split, listed, or set as parallel items side by side. Bullets are fragments with one idea each, about 15 words or fewer, and never chain clauses with semicolons. A section that runs past about half a page of continuous prose must be restructured.

Headings use sentence case. Each instruction lives in exactly one place: a phase's opening line sets up, what follows carries the content, and neither repeats the other. The aim is to include what a teacher needs to teach and omit what merely demonstrates rigor.